**`sourcing-output/bid-comparison.html`**

`sourcing-output/bid-comparison.html` is the bid comparison page written by the supplier-quote-request skill in Claude for Manufacturing, and the only report that skill saves as a page rather than printing. It opens with the recommendation and the next-step question, continues with the table and its Readiness column, then shows the drafts expanded, and ends with the detail. The accompanying reply is a short summary plus every draft in full. When no file can be written, the entire comparison is printed in the reply.